A recipe planner displays whatever sits in the first content block of each Claude API response. Since moving to Claude Sonnet 5.5, the app sometimes shows an empty bubble, or crashes looking for text that isn't there.

The shortcut assumes the opening block is always text, and with Claude Sonnet 5.5 that isn't guaranteed. Under adaptive thinking, a response may open with a `thinking` block, and with the default `display: "omitted"` that block's `thinking` field is empty. Under `thinking: {"type": "between_tools"}`, the setting that skips up-front thinking, a response may open with a progress-update `thinking` block, which carries a summary of a note the model wrote about its work.

The developer should walk through all the content blocks and handle each according to its type. The reply comes from the `text` blocks, wherever they fall, and `thinking` blocks are handled separately.